Claude Opus 5 has a system card, a document with detailed documentation of the model, at https://www.anthropic.com/claude-opus-5-system-card. Claude Sonnet 5 has a different one, at https://www.anthropic.com/claude-sonnet-5-system-card. Titled the Claude Opus 5 System Card and the Claude Sonnet 5 System Card, they appear as two distinct entries on the Model cards page of the Claude Platform documentation.